**I often kick off Cowork tasks from my phone. Does the desktop app on my computer have to be running for Claude to browse?**

That depends on the **Preferred browser** you chose under **Settings > Cowork** in Claude Desktop.

With "Built-in browser" selected, Claude Cowork tasks started on web or mobile use the browser inside your desktop app, and the app has to be open and online.

With "Chrome (Claude in Chrome)" selected, tasks on web or mobile use the Claude in Chrome extension directly. Your session still needs to be connected to a desktop, but the Claude Desktop app itself doesn't have to be open.